Lucía, a DevOps contractor for a real estate listing firm, reads that a link-source setting accepts "all" or "none" and wonders how to write that choice in Terraform. In the Anthropic Terraform provider's `anthropic_beta_bedrock_agent` resource, which defines a Managed Agents agent on Amazon Bedrock, the choice is written as a nested attribute. Both `web_fetch.url_sources.client_tool_results` (custom tools' results) and `web_fetch.url_sources.server_tool_results` (results of `web_search` and `web_fetch`) offer the same four optional nested attributes: `all`, `except`, `none` and `only`. The `all` and `none` objects have no fields of their own, while `except` and `only` carry a `tools` list. Under `tools.agent_toolset_20260401.configs.web_fetch`, her configuration becomes:

```terraform
url_sources = {
  client_tool_results = { none = {} }
  server_tool_results = {
    except = { tools = [{ name = "web_fetch" }] }
  }
}
```